**Q: A teammate told me a meeting host can make everyone authorize a Zoom App before they use it. Is that true, and where is it set?**

Your teammate is right. The Guest Mode example in the Zoom plugin of Anthropic's knowledge-work-plugins repository says meeting hosts can require all participants to authorize before using the app. This is configured in the Marketplace app settings, under the "Guest Mode" feature. When it is enabled, two groups see the authorization prompt immediately: unauthenticated users, meaning external guests with no Zoom account, and authenticated users, meaning Zoom users who haven't yet authorized the app.